A message beginning `Your organization's settings don't allow this model here` is what a Team plan member normally sees after picking an unlisted model in a unified Claude experience conversation that is running in a remote Cowork session. Before the conversation moves to such a session, as it does to work with files or run code, its model isn't checked. On arrival, an unlisted model is normally swapped for a listed one without any notice. The list being applied is `availableModels` in the organization's Claude Code server-managed settings.